**Code review: repointing an `ant` profile at another workspace**

A teammate's setup notes for `ant`, the Claude API command-line tool, contained these steps for a developer machine:

```sh
ant profile set workspace_id wrkspc_01... --profile research
ANTHROPIC_PROFILE=research ant models list
```

**Comment 1: the first line assumes that `research` exists.** A profile is a named bundle of config and login tokens. `ant profile set` changes config keys such as `workspace_id`, `base_url` and `organization_id`, but only on a profile that is already there. It has no create behavior. Profiles come from `ant auth login --profile <name>`, which makes one when the name is new and offers an organization and workspace picker in the browser.

**Comment 2: the edit leaves old tokens alone.** Even where `research` exists, credentials issued earlier stay bound to their original target. A token for the new workspace appears only after another login under that profile.

**Comment 3: a missing profile behaves differently by version.** With `ant` 2.17.0 or later, the second line errors if the profile is absent, unless `ANTHROPIC_API_KEY` or `ANTHROPIC_AUTH_TOKEN` is set. Older releases silently skip the name and don't fall back to the active profile. Lacking a key, token, federation settings or platform settings, they send the request without any credential.

**Suggested revision for a new machine:**

```sh
ant auth login --profile research --workspace-id wrkspc_01...
ANTHROPIC_PROFILE=research ant models list
```

The login creates the profile, and `--workspace-id` binds it to the workspace without showing the picker. Where the original `ant profile set` line is kept for an existing profile, follow it with `ant auth login --profile research`.